Equipping a Claude Managed Agents (beta) agent with tools from an MCP (Model Context Protocol) server takes a declaration and a toolset. The declaration records where the server lives and assigns it a name. The toolset refers back to that same name. Python code passes the first in `mcp_servers` and the second, of type `mcp_toolset`, in `tools`, both to `client.beta.agents.create`.

```python
server = {"type": "url", "name": "my-tools", "url": "https://my-mcp-server.example.com/sse"}
toolset = {"type": "mcp_toolset", "mcp_server_name": "my-tools"}

agent = client.beta.agents.create(
    name="MCP Agent",
    model="claude-opus-5-6",
    mcp_servers=[server],
    tools=[toolset],
)
```